**The top-level `user_profile_id` field on Amazon Bedrock**

`user_profile_id` is the top-level request body field that carries a user profile ID to Amazon Bedrock, attributing the Claude request to an end customer. The latest SDK client for `bedrock-mantle` (Claude in Amazon Bedrock) fills in the field for you. In Python, that client is `AnthropicBedrockMantle`, shown here calling `anthropic.claude-opus-5-5`:

```python
from anthropic import AnthropicBedrockMantle

client = AnthropicBedrockMantle(aws_region="us-east-1")

message = client.messages.create(
    model="anthropic.claude-opus-5-5",
    max_tokens=1024,
    messages=[{"role": "user", "content": "Hello, Claude"}],
    user_profile_id="uprof_011CZkZCu8hGbp5mYRQgUmz9",
)

print(message)
```